# Recipe: attach a free look at the page to a batch reply (Python)

**Use when:** your executor answers batch actions (several member calls in one turn) from the browser use tool, `browser_toolset_20260801`, and you want Claude to see the outcome without asking for it.

**Starting point.** The reply to a batch is one `user` message with a `tool_result` for every `tool_use`, each echoing `toolset_name`. A successful action needs little content; `Clicked element ref_3.` is enough. The computer use tool's batch contract works the same way, except for the halt text and what successful results contain.

**Code.** Here `blocks` are the turn's `tool_use` blocks and `results` their results in matching order. Each `content` is already a list of content blocks, and every call succeeded.

```python
TAB_MEMBERS = {"new_tab", "switch_tab", "close_tab", "list_tabs"}

def attach_observation(blocks, results, observation):
    for block, result in reversed(list(zip(blocks, results))):
        if block.name not in TAB_MEMBERS:
            result["content"].append(observation)
            return
```

**Why the loop skips members.** The four tab-management results must hold one `browser_state` block and nothing more, so the search walks backward to the last result of another kind. Those other results can combine text or an image with a `browser_state` block, such as an updated URL after a `key` press.

**Choosing the observation.** A fresh accessibility tree often costs fewer input tokens than an image of a typical page and supplies element references for immediate use. Pick a screenshot when layout, images, or rendering state matter.

**When to leave it out.** Supported models such as `claude-sonnet-5-6` typically end a batch with `screenshot`, `read_page`, or `get_page_text`, so the attachment is an optional way to save a round trip, and a screenshot per call is unnecessary.